Hoping to make Claude wrap up, the maintainer of an astronomy club's comet-alert bot strips web search out of the follow-up request after an interrupted answer. Some of those follow-ups now fail validation.

The interruption is a `pause_turn` stop reason, which the Claude API returns when it pauses the server-side loop that runs tools such as web search. A paused turn can end on a `server_tool_use` block, the record of a call to a tool that Anthropic runs, before that tool has executed. If the continuation request does not define the tool, the API returns a validation error.

The bot should pass the paused response back as-is and repeat the original tool list:

```python
tools=[{"type": "web_search_20250305", "name": "web_search", "max_uses": 10}]
```

To bound the work, it can cap the number of continuations, as with any retry loop.